At a large insurance company, an analyst named Femi installs an add-on package in Claude and a caution banner appears. A teammate tried a different one and couldn't install it at all.

Both results come from skill scanning. When an organization is on the Claude Enterprise plan and has skill scanning turned on, plugins (packages of skills, connectors, and sub-agents) are checked for malicious content. The check happens at two moments: when a plugin is installed and when it is updated.

A plugin found to contain malicious content is blocked, which explains the teammate's case. One that may carry risk shows a caution banner, which is what Femi saw. The check applies only under those two conditions, Enterprise plan and scanning enabled, and the general advice to install plugins only from trusted sources still holds.